**Q: Is there evidence that programmatic tool calling saves money, or does it just trade quality for fewer tokens?**

Its documentation reports 24% fewer input tokens on agentic search benchmarks, along with a higher score, so quality did not drop in that measurement. Treat the figure as directional and confirm it on your own eval.

Programmatic tool calling on the Claude API runs tool calls from code, so only the filtered result enters the model's context. It fits chains of calls whose intermediate results don't matter. One example is listing a customer's orders, looking up each shipment, and keeping only the late ones: the full order list and the individual lookups stay out of context, and the model receives the short list of late shipments.